**Works in the terminal, quits at once in the build pipeline**

Sam's smoke test calls a protected MCP server through the MCP Inspector CLI. At his desk it leads him through a browser login, even when he saves the output with `2>&1 | tee`. On the build server the same command ends right away with `auth_required`.

Interactive OAuth in the Inspector CLI needs a TTY (an interactive terminal) on stdin or stderr, or the environment variable `MCP_AUTO_OPEN_ENABLED=true`. The `tee` version works because only stderr and the output are piped, while stdin stays a TTY.

A normal CI job meets neither condition. The CLI therefore fails fast with `auth_required` and does not wait up to fifteen minutes for a callback nobody will complete. For CI, Sam should be explicit and add `--stored-auth-only`, which uses a stored token or fails immediately.